Tidying up before winter, a ski resort's developer wants to clear an old certificate authority (CA) from the link that lets Claude read lift-status data. She needs the slot for a new CA and assumes the removal is harmless housekeeping.

That link is an MCP tunnel in Claude Enterprise, and a tunnel holds two CAs at most, so freeing a slot means revoking one. Revocation has no grace period. Requests start failing immediately on every install that still uses the revoked CA, and they keep failing until an Owner adds that CA again or you replace it.

She should first establish which CA each install uses, then choose only one that nothing depends on. An Owner, meaning an Owner or Primary Owner, opens the tunnel's page from **Organization settings > Tunnels** in claude.ai, and the two of them revoke the unused certificate together.